**Q: Give me the exact setting names to edit so that my existing files point at the replacement MCP tunnel (Claude Enterprise, after a compromise). I look after both Helm and Docker Compose installs.**

On Helm there are three. Change `tunnel.id` and `tunnel.domain`, and set `tunnel.connectTokenSecret` to the Secret that holds the new token. With Argo CD, make those changes in the Application.

On Docker Compose there are two, both in `.env`: `TUNNEL_ID` and `TUNNEL_DOMAIN`.

Make the edits after the Owner creates the new tunnel and before you install. They apply only to files that you can reuse. If the old tunnel's banner said "This is a beta tunnel," start from a new `values.yaml` on Helm or a new directory on Docker Compose.